Seeing the current state of an app while it is being built is handled by a live preview that is updated on every save. A user who describes a Progressive Web App (PWA) and has Claude design its screens, logic and stored data can therefore look at the result after each save. This is a feature of building with Exotool, a plugin in the Claude plugin marketplace.